A draft curriculum sequence can be audited against Oak National Academy's own sequencing. The reference points are Oak's thread-graph, which is made up of coherently sequenced units, and the statements of prior knowledge recorded by each unit. Claude users who add the Oak National Academy plugin from the Claude marketplace get a component that carries out this audit, named `sequencing-auditor`.